A farm management software team wants Transcripts and Safety Cases sent to its own Amazon S3 bucket, but the Claude Console refuses the bucket under **Safety Case and Transcript storage**. The team has already checked its IAM roles, and none has a fixed name such as `anthropic-efs-ingest`.

That rules out the fixed-name case in Enterprise Frontier Safeguards (EFS, in beta) customer-owned storage, which calls for a new bucket. The normal step is to read the failed checks, correct what they list, and save the workspace again.

Some messages belong with the Anthropic account team instead:

* The bucket can't store Cases and transcripts.
* Storage can't be attached for transcripts yet.
* The single failed check starts with "Another organization's External Storage".

The team's message says storage can't be attached for transcripts yet, so it contacts its account team.